Connected apps affect the data you entered in a custom Claude for iOS widget (beta on Pro, Max, and Ultra). The entries are lost if you disconnect or turn off an app the widget uses, or take back the widget's access to an app. The same happens with an app used by the widget's scheduled task, if Claude listed that app in the widget. Some edits erase entries too: asking Claude for a change that adds a site or more access, or that removes a connected app, your location, Claude, or content from a scheduled task or a chat.